The `output` object is one of three required top-level fields when a batch job is submitted to Zoom AI Services Scribe with `POST /aiservices/scribe/jobs`. In the Zoom plugin's Scribe API reference, found in Anthropic's knowledge-work-plugins repository, it has these subfields:

```
destination
uri
layout    (SINGLE, PREFIX, ADJACENT)
auth.aws.*
```

The `auth.aws.*` entry stands for AWS credentials, and `layout` takes one of three listed values.